Reducing handoffs with AI discovery is presented as a way to empower small teams in an engineering organization. How to do this is one of the learning topics of an on-demand session on claude.com about moving toward a decision-constrained organization. The speaker is Will Larson, CTO at Imprint, and the webinar is called "How to Roadmap with Decisions Rather Than Dates."